An access request lands in the cloud team's queue at a car-rental company: a reporting job needs to read token usage for a damage-report summarizer, which runs on Claude Models on Google Cloud (Anthropic managed). The requester has also asked for an Anthropic Admin API key.

The key is the wrong thing to ask for. On this platform, the usage endpoint of the legacy Usage and Cost API is authenticated with Google Cloud credentials instead of an Admin API key, and the request goes through the organization-level base URL.

What the cloud team needs to review is the IAM role. Among the predefined roles, `roles/claude.admin` alone allows this call. The endpoint covers usage only, so cost data would come from the Usage and Cost Analytics API (beta) or the Claude Console's **Cost** page.